**When the fallback model is rate limited or overloaded**

Fallback in the Claude API hands a declined request to another model, and that model has to be able to run. If it is overloaded or has hit a rate limit, it produces no answer and the application gets a refusal back. After identifying this cause, the developer can retry on another model in their own code where the refusal category allows it. The place in the response to look is `stop_details.recommended_model`, which holds a model name in these two cases.